An implausible record count, stray nulls that skew a result, numbers outside a reasonable range, gaps in a time series, and subtotals that fail to add up to totals are five ways an analysis can go wrong. Each has a matching check: row count sanity, null check, magnitude check, trend continuity and aggregation logic. A concern from any of them should lead Claude to investigate and record caveats. The checks make up the "Validate Before Presenting" step of the `/analyze` skill in Anthropic's Data Analyst plugin.